Whether Anthropic's infrastructure or your own hosts an agent's sandbox is a choice that Claude Managed Agents (beta) leaves to the developer. A team that wants tools to run on its own infrastructure uses a self-hosted sandbox. A team that wants an Anthropic-managed sandbox sets `"type": "cloud"` in the config. The agent definition holds the model, system prompt and tools, while the resource that records this sandbox choice is the environment.